Prefix matching is the rule that decides whether a Claude API request reads from the prompt cache. The match is exact to the byte and follows a fixed order: tools come first, the system prompt second, and messages last. Wherever a difference appears, all content after that point is invalidated. The API then writes that affected portion of the prefix to the cache again rather than reading it, so an altered tool definition also takes down the cached system prompt and messages.